**User approved on Claude's page and landed on my callback during connector sign-up. What now, in order?**

With signing in with Claude (beta), your authorization server identifies the person in four steps:

1. Use the returned `state`, your own random value, to find Claude's saved authorization request, and check the `iss` on the callback.
2. Exchange the code, then validate the ID token.
3. Search for an existing account, first by `sub` (the identifier your OAuth app gives the person) and then by email address. An email match can require the person to log in to that account first.
4. If neither lookup finds an account, present your privacy policy and your own terms. Create the account only after that.